**Does revoking one token in a Claude sign-in knock out the others, or just the one I send?**

That depends on whether the sign-in included the `offline_access` scope. For signing in with Claude (beta):

- **With `offline_access`:** the sign-in creates a sign-in connection between the person and your app. Sending its newest refresh token, or the access token that came with it, ends the connection along with all of its access and refresh tokens. A token from before the person's latest `offline_access` sign-in doesn't end it.
- **Without `offline_access`:** there's no connection. Sending the access token ends that single token, and `revoked_connection_ids` in the response is empty.

Both cases use the `token` parameter of the revocation request.